If you worry that an agent might escape its sandbox, follow injected instructions, misuse a credential, or exfiltrate data, you need a report that describes the agent's action, backs it with evidence, and suggests a remedy. Those three items make up each finding produced by risk detection, the self-hosted Claude Managed Agents feature that checks for sandbox escape, prompt injection, credential misuse, data exfiltration, and other risk categories.